`basic` is the one client scope that stays when the Keycloak client for a self-hosted Claude Managed Agents deployment is first created. Every other entry on the **Client scopes** tab is removed, and the list continues onto a second page where `roles` and `web-origins` also have to go. One more change is made in the client's dedicated scope, where **Full scope allowed** is turned off.